**Worked example: matching four questions to four integrations**

An IT lead at a company on a Claude Enterprise plan has four questions about the deployment. The Primary Owner has already enabled the Claude Compliance API, the interface on which security vendors build their Claude integrations, and an access key exists.

*"Would we notice if connector auto-approval or SSO enforcement changed?"* The lead shortlists Bluebear Security. It checks those two settings continuously against a secure baseline, along with trusted devices, permission bypass, network egress, and data retention. A drifting control produces an incident with remediation steps, and Bluebear also connects Claude activity to what AI coding agents ran on developer machines.

*"Can we see risk without deploying an agent?"* Cloudflare's CASB (cloud access security broker) integration fits, since it offers agentless visibility into posture, data, and compliance risks across the company's Claude use.

*"Who uses Claude, and what are we spending?"* CloudEagle.ai gives IT and security teams first-party visibility into who uses Claude and whether their access is current. It pairs that activity data with usage and spend analytics and with automated provisioning and deprovisioning, so Claude is handled like every other SaaS and AI tool.

*"Where is the inventory of our AI usage?"* Capsule Security converts members, conversations, and activity into an auditable AI inventory. On top of it, Capsule provides continuous visibility, detection of data leakage and of rogue agents, and audit-ready governance over Claude usage.

Each of the four vendors has a setup guide for connecting the company's instance.